**User-level cost and usage reports**

For cost reported at the user level, the request is GET /v1/organizations/analytics/user_cost_report and the response type is `BetaAnalyticsCostUsersItemsReportPageCursor`. For usage at the user level, the request is GET /v1/organizations/analytics/user_usage_report and the type is `BetaAnalyticsUsageUsersItemsReportPageCursor`. Code written with the Anthropic TypeScript SDK makes these beta requests through `userCostReport.list` and `userUsageReport.list`, both under `client.beta.organization.analytics`.

```ts
// User-level cost
client.beta.organization.analytics.userCostReport.list({ ...params })
// User-level usage
client.beta.organization.analytics.userUsageReport.list({ ...params })
```